Hoping for more careful schedules, the developer of a youth soccer league's fixture planner wants to give its agent more room to reason during playoff season and less in quiet months. The agent runs on Claude Opus 4.5 in Claude Managed Agents. He remembers a number that he once set on Messages API requests, `budget_tokens`, and looks for its equivalent.

Managed Agents has none. On Claude 4.5 models it uses extended thinking, the mode in which Claude thinks against a token budget, and it sets that budget itself. A developer can't raise it for playoffs or lower it afterward. `budget_tokens` belongs to the `"enabled"` type of the `thinking` field in the Messages API, where extended thinking is deprecated, and an agent has no `thinking` field.

On models other than Claude 4.5, Managed Agents uses adaptive thinking, and Claude determines whether and how much to think.